**We have a handful of announcement channels and I keep missing things that matter to my team. Could Claude keep an eye on them for me and only tell me about the relevant bits?**

Yes, Claude Tag can watch channels you name and post in your current channel when something matches a topic. Set it up with one message:

```text
@Claude watch #product-announce, #eng-announce, and #design-announce. Once a day, post here if anything is relevant to user education. Skip days with nothing.
```

That message spells out two things, the channels to watch and the topic to look for, and naming both is what keeps a watch useful. The channel you're typing in can be covered as well: try "keep an eye on this channel and post a morning summary".